With vaults, a developer using Claude Managed Agents registers credentials on a per-user basis, and does so when creating sessions. Authentication is the job that vaults address. They are part of Managed Agents, which has beta status on Claude Platform. Vaults answer a different question from outcomes, another Managed Agents feature: an outcome defines the end result that a session should reach, whereas vaults concern the credentials registered for each user.